**Questions and answers: what unlocks three December 2026 Claude Platform features**

*I want users to see what Claude is doing while it thinks. What do I send?*
Use thinking titles, brief status lines about the work in progress. They are in beta and work on Claude 4 and later models. Make the request a streaming one, include the `thinking-display-titles-2026-12-01` beta header, and set `thinking.display` to `"titles"`.

*Will I get the thinking summary too?*
No. With that setting, the titles replace the summary.

*My MCP tool produces charts. Can Claude see them?*
Yes, through the MCP connector's beta support for images from MCP tools, which launched on December 18, 2026. Add the `mcp-client-2026-11-21` beta header and the images that the tool returns are passed to Claude.

*Where do those images show up for my own code?*
The response includes them in the `mcp_tool_result` block.

*Can I pull Claude Academy course completions into a report?*
A Claude Enterprise organization can. The Admin API shows the courses each member took and which members finished them. The credential is an Enterprise Admin API key with the `read:academy` scope.

*Is any Enterprise organization excluded?*
The Claude Academy endpoint is unavailable when HIPAA readiness is enabled for the organization.

| Feature | What enables it |
|---|---|
| Thinking titles (beta) | `thinking-display-titles-2026-12-01` header, streaming, `thinking.display` set to `"titles"` |
| Images from MCP tools (beta) | `mcp-client-2026-11-21` header |
| Claude Academy enrollments | Enterprise Admin API key with `read:academy` |